**`offline_access` and refresh tokens for Claude custom connectors**

`offline_access` is a scope that Claude requests when a custom connector's authorization server lists it under `scopes_supported` in its metadata. It matters to developers building custom connectors, which link Claude to remote MCP (Model Context Protocol) servers, because the authorization server needs to issue refresh tokens to keep people signed in.